**The "Admin curated" posture for Claude**

"Admin curated" is a governance posture in which admins provision Claude skills and plugins and users consume them. Users can't create personal skills, and both peer-to-peer and peer-to-org sharing are disabled. The skill and plugin policy settings in Organization settings are:

- Skills: On
- User-created skills: Off
- Skill sharing: Off
- Publishing: Off

Skills and plugins therefore come from admins only.